**Is there a Claude plugin that lets me look at a PDF and mark it up directly?**

Yes. PDF Viewer is a plugin listed on the Claude marketplace at claude.com/marketplace/plugins/pdf-viewer. It opens PDFs in a live interactive viewer, where you can view a document, annotate it and sign it. The listing's own summary reads: "View, annotate, and sign PDFs in a live interactive viewer." The page carries an "Add to Claude" button for adding the plugin.